An educator who already uses an AI tool other than Claude.ai can still do the hands-on practice in Anthropic and Teach For America's training for pK–12 teachers and staff. Having some AI tool available is recommended, and any one is suitable, although the examples are shown in Claude.ai. This applies to the Claude Academy course "AI Fluency for pK–12 educators."